**Q: I'm brand new to Zoom's API and I'm setting up our conference rooms. How do I see which locations already exist, and how would I add another one?**

Both jobs use the same Zoom Rooms API path, `/rooms/locations`, and the HTTP method decides what happens:

```http
GET https://api.zoom.us/v2/rooms/locations
POST https://api.zoom.us/v2/rooms/locations
```

The `GET` request lists Zoom Room locations, and its operation ID (the name the API gives the call) is `listZRLocations`. The `POST` request adds a location and has the operation ID `addAZRLocation`. Both appear among the 10 Zoom Rooms Location operations in `rooms.md`, the endpoint inventory of the Zoom plugin's rest-api skill in the anthropics/knowledge-work-plugins repository.